When two Claude API mechanisms both shrink the same context window, their settings decide how the work is divided. Raising the clearing trigger above 30K tokens and moving from `keep=4` to `keep=6` lets compaction, which summarizes the conversation, share the load with tool-result clearing (`clear_tool_uses_20250919`, beta `context-management-2025-06-27`), which drops old tool results. This adjustment appears in the combined run of the Claude Cookbook's context engineering example, published March 20, 2026.